# Questions and answers about the Public Holdings connector

**What is Public Holdings, and where is it found?**
It is a connector in the plugins section of the Claude marketplace. Through it, a user's Public investment portfolio comes directly into Claude.

**How does it describe itself in one line?**
The tagline reads "View your Public portfolio, market data and preflight trades".

**What does the listing claim about working this way?**
The marketplace listing claims that users can skip the friction of switching between apps. It also claims that they can execute their entire investing strategy with simple prompts in plain English.

**How many tools does Public Holdings list?**
There are 24. Of these, 23 have names starting with `get_`.

**Which tool breaks that naming pattern?**
The one exception is `check_setup`, the only tool of the 24 whose name does not start with `get_`.

**Are there tools for events?**
Yes, five of the 24 tools in Public Holdings have "event" in their names:

```
get_current_event
get_event_categories
get_event_contract_bars
get_event_details
get_event_summary
```

Going by their names, these refer to the current event, event categories, event contract bars, event details and an event summary.

**How is the connector added?**
The Public Holdings page in the Claude marketplace has an "Add to Claude" button, which opens in a new tab.